**I was around for the old CWG Discord. Where did MCP's Working Group and Interest Group model come from, and did existing groups have to restructure?**

It grew out of what you saw there. SEP-1302, the Model Context Protocol governance proposal created on 2025-08-05 (Final, preserved as a historical record), drew on experience with the informal Community Working Groups in the CWG Discord and with the Steering Committee Working Groups. As precedent, it cites W3C's similar notions of Working Groups and Interest Groups.

No restructuring was called for. The migration path for existing CWG and Steering groups was a matter of sorting each into "working" or "interest", and the proposal stayed out of the way of whatever already worked in a group's structure.